**Cost and shape of verifying preserved thinking**

Three short requests, charged at the model's normal rates, are what it costs to verify the Claude API's preserved-thinking check on a model such as Claude Sonnet 5.5. That check ties each thinking block to the conversation before it. A single-turn exchange first creates ("mints") a thinking block. The block then goes back twice: once honestly as the second turn, and once after the opening user message has been changed. State the cost and get the user's approval before running it on their behalf. This one-mint, two-replay sequence is the `--self-test` mode of the Python script `drop_block_probe.py`.